Darnell is wiring up a helper agent for a warehouse team. It needs an inventory connection on top of the ones it already gets from its parent, and he also wants to choose which memory it draws on.

Two optional fields of a Claude Agent SDK `AgentDefinition` cover both needs. `mcpServers` adds MCP (Model Context Protocol) servers to any that the subagent inherits, and each entry is either a server name or an inline config object. `memory` sets the agent's memory source and takes one of three values: `'user'`, `'project'` or `'local'`. Here is Darnell's definition in the TypeScript SDK, with a server added by name:

```typescript
const agents = {
  "stock-checker": {
    description: "Answers questions about stock levels.",
    prompt: "You look up and explain stock levels.",
    memory: "project",
    mcpServers: ["inventory"]
  }
};
```